Imagine a Claude API response with three search attempts: one returns a long list of pages, one returns a single page, and one fails with `invalid_tool_input`. The first two count as one use each, because the size of the result list has no effect on the count. The third costs nothing as a search, since failures that produce an error are left off the bill. These are the counting rules of the web search tool.